Prompt engineering has a key advantage over fine-tuning, according to a reference answer in the Claude Cookbook's retrieval augmented generation (RAG) guide (July 2, 2024): it adapts a model to a domain through domain-specific context placed in the prompt, with no retraining. In the recorded evaluation, the Claude 3.5 Sonnet judge marked an answer incorrect because it discussed resource efficiency, cost and speed and missed this point about domain adaptation.